Sizwe, a junior analyst at a shipping firm, has two puzzles about capital letters. A Snowflake column was named in mixed case and he isn't sure how to refer to it, and he is moving MySQL queries from a Windows laptop to a Linux server.

Both are covered in the SQL dialect reference of the data-context-extractor skill, in the data plugin of Anthropic's knowledge-work-plugins repository. In Snowflake, identifiers (names of things such as tables and columns) are uppercase by default unless quoted, so a case-sensitive name goes in double quotes:

```sql
"Column_Name"
```

In MySQL, the operating system matters: table names are case-sensitive on Linux but not on Windows. Before running his queries on the Linux server, Sizwe should make sure that each table name matches the capitalisation of the real table.